Reading every audience that a member has shared their plugin with takes no manual paging in Python. A `for share in shares:` loop requests further pages by itself whenever they are needed. A Claude Enterprise administrator whose Enterprise Admin API key has `read:plugins` passes the member-owned plugin's ID to the Python SDK's Plugins API method `client.organization.plugins.shares.list` and loops over what it returns:

```python
client = anthropic.Anthropic()

shares = client.organization.plugins.shares.list("plugin_01Mr2wP7sU3aJ8vX5cY6nS9t")

# Automatically fetches more pages as needed.
for share in shares:
    print(share.plugin_id)
```